# Scaling the MCP connector from one server to many

The MCP connector is a beta feature of the Claude Messages API that reaches remote Model Context Protocol (MCP) servers directly. One request can use several servers, and each is described twice. A definition in `mcp_servers` gives its `type`, `url`, `name`, and `authorization_token`. An MCPToolset, an entry of the form `{"type": "mcp_toolset", "mcp_server_name": "<name>"}` in the `tools` array, corresponds to that definition. Three servers therefore mean three definitions and three toolsets.

More servers bring more tools to choose from. A model such as `claude-opus-5-6` bases its choice on the tools' names and descriptions, so a description that states clearly and specifically what a tool does leads to more accurate selection.

When the total reaches dozens of tools across several servers, consider turning on `defer_loading` and using the Tool search tool with it. Together they surface only the relevant tools for a given query. The setting can be applied to one server through its toolset:

```json
{
  "type": "mcp_toolset",
  "mcp_server_name": "mcp-server-2",
  "default_config": {
    "defer_loading": true
  }
}
```

A server that requires OAuth needs an access token, and the MCP inspector can obtain one for testing. With Node.js installed, run `npx @modelcontextprotocol/inspector`, choose **SSE** or **Streamable HTTP** under **Transport type**, and type in the server URL. The sequence is then **Open Auth Settings**, **Quick OAuth Flow**, authorization on the OAuth screen, and **Continue** until the inspector shows **Authentication complete**. The resulting `access_token` value belongs in the `authorization_token` field of that server's definition.